Every month Olga, a finance partner for an engineering department, takes the spend figures that developers see in Claude Code and corrects them in a spreadsheet. Her company negotiated its own rates, and the figures are based on list price.

Claude Code's `modelPricing` setting removes that step. It reports spend at the organization's contracted rates instead of list price, so the reported amounts reflect what the company agreed to pay.

Olga cannot arrange this by asking developers to edit their own files. `modelPricing` works only in managed settings, which are the settings an organization deploys. It is out of scope for the user file `~/.claude/settings.json`, the project file `.claude/settings.json`, and the local file `.claude/settings.local.json`. She sends the contracted rates to the administrator who deploys Claude Code's managed settings and asks for `modelPricing` to be added there.